REVIEW.md is the code review instruction file in the anthropics/anthropic-sdk-python GitHub repository, home of the Anthropic SDK for Python. It lists issues that reviewers should report as "Important", alongside functional bugs, and issues they should not report. A generator writes most of the file. The exception is the part headed "This repository's own rules", which holds the rules for reviewing the repository's hand-written code. According to the file, a change anywhere else in it belongs in the generator.